**Is there a Claude plugin that gives it real compile errors and go-to-definition for Java code?**

Yes. MSApps Java LSP, a plugin in the Claude marketplace made by MSApps, is built for this. Its listing describes it as "Real-time Java code intelligence for Claude" and names four capabilities: compile errors, go-to-definition, find references, and type info. The plugin gets this information through the Eclipse JDT Language Server, known as jdtls, a language server for Java; the "LSP" in the plugin's name stands for the language server protocol. You add it from its marketplace page with the Add to Claude button.